**What a Bundle provides and what governs edits to it**

Bundles are how Claude Tag, Claude's Slack teammate feature, gets access to an organization's tools. Each is a named set of access that the Claude Tag API (beta, Claude Enterprise only) attaches to a channel or workspace. The API can also change a Bundle's instructions, GitHub repositories, loaded plugins, service credentials, and allowed or blocked domains. Whether a given change is accepted or refused depends on the Bundle rules and limits.